# Delivery guarantees in the MCP Events extension

The Events extension to the Model Context Protocol (SEP-3415, created 2026-10-05, status Final) lets an MCP client subscribe to happenings in an upstream system, such as a new email or an incident, so that an agent can react. The SEP records the design as accepted, and the current MCP specification is authoritative for later changes.

Reliable, ordered delivery is supported by the extension but not required. The mechanism is the cursor, a server-defined value that lets a client resume after a disconnect. When the upstream is durable, the cursor makes at-least-once delivery with replay achievable. Many upstreams are push-only and keep no history, however, and a mandate would force their servers to fake reliability. Such a server may return `cursor: null` to opt out.

For a related reason, the MCP layer has no unified consistency model. Gmail, Slack, PagerDuty and other upstream systems each have their own model. One model laid over all of them would be either too weak to be useful or too strong to implement across such different backends. A server that needs stronger guarantees can implement them itself.

The opacity of the cursor is what leaves room for this. It can hold sequence numbers, timestamps or composite positions. A server wrapping a Kafka topic could expose partition offsets as cursors and offer exactly-once semantics within a partition. A database change-data-capture server could use LSNs (log sequence numbers) as cursors and guarantee causal ordering.

Most agents do not need guarantees that strong. For most use cases, such as reacting to new emails, triaging alerts and responding to messages, eventual consistency with deduplication is sufficient.